**Q: If the model's finding reproduces and comes with a working exploit, the developers have to accept it as a real vulnerability, don't they?**

Not necessarily. Anthropic's guide "Using LLMs to secure source code" (May 27, 2026) describes one team that scanned a large project and had a 40% false positive rate. The findings were reproducible, and the proofs of concept (PoCs) proved exploitability. The dev team that owned the code still dismissed them as false positives, because the bugs didn't fit the project's threat model, its definition of what counts as a vulnerability. The guide pairs this with a remark from another team's CISO, who said the model has "good context of the code, but not good context of us."